# Retrospective: three jobs that misbehaved during our analytics cutover

**Context.** We are a Claude Enterprise organization. We pointed three scheduled jobs at the Usage and Cost Analytics API (beta), replacing calls to the Claude Enterprise Analytics API reports. Access was the easy part: our existing key worked, and the one header we added was `anthropic-beta: analytics-usage-cost-2026-08-24`.

**Job 1: the model report went quiet.** A misspelled name sat in our `models[]` list. We had relied on the legacy 400 error for unrecognized model names to flag such typos. On `/analytics/usage` and `/analytics/cost`, an unrecognized name matches nothing, so no error came back and the intended model was missing from the report. We now check that every model we expect shows up in the rows.

**Job 2: the product summary returned 400.** It sent `exclude_deleted_users` while grouping only by product. That parameter requires `group_by[]=actor`. With the grouping in place, it drops only rows whose actor is a user with `deleted: true`. Rows for other identities and rows with `actor: null` remain.

**Job 3: the per-minute export broke two rules.** It asked for a week of `1m` buckets and omitted `ending_at`, both of which `usage_report` and `cost_report` allow (`1m` buckets there can span up to 31 days). The new endpoints require `ending_at` whenever `time_bucket_width` is set and limit `1m` buckets to 24 hours per request. The job now makes one request per day. The outer window was never the problem, since the earliest date, the 456-day lookback and the 31-day span are unchanged.

**How we covered the gap.** While fixing these, we ran the old jobs again. `usage_report`, `cost_report`, `user_usage_report` and `user_cost_report` under `/v1/organizations/analytics/` are legacy, and they remain supported.